**`claude agents` and the workspace trust dialog**

The `claude agents` command opens agent view, Claude Code's research preview screen for background sessions. If you haven't yet accepted the workspace trust dialog for the current directory, the command shows that dialog first. It is the same dialog that plain `claude` shows.

```bash
claude agents
```

Accepting saves trust for the workspace and continues. Declining makes Claude Code exit, and agent view never opens.